**Is it only org owners who can touch Claude Tag Bundles in claude.ai? I need to route change requests for the ones our automation can't edit.**

Owners aren't the only option. When the Claude Tag API (beta, Claude Enterprise only) can't change a Bundle's contents, route requests by role. Organization owners and Claude Tag admins both create, edit, and delete Bundles in claude.ai. Channel managers and on-call members can make limited changes to some Bundles, which may cover a small request. One task is reserved: deleting a Bundle that a channel rule applies takes an organization owner. A channel rule applies a Bundle to channels by name, so send those deletions to an owner, not an admin.